# How to add a product's plugin to Claude and connect it

A plugin is an installable package for Claude. Where one exists for a product you use, it bundles two things: the product's MCP connector, which gives Claude access to the product, and the skills, or written task instructions, that use that connector.

1. **Open claude.ai or the Claude desktop app** and sign in with the account you plan to use elsewhere.
2. **Go to Customize in the sidebar**, or visit https://claude.ai/customize. If your sidebar shows **Plugins** rather than **Customize**, select that. This one location is where connectors, skills, and plugins are all added.
3. **Add the plugin** for your product.
4. **Sign in to its connector from the plugin's page.** Signing in is a separate step that comes after the plugin has been added.

## Reviewing your connectors

To see the MCP connectors you have added to Claude, go to the **Your connectors** page at https://claude.ai/customize/connectors/yours.

## Where the plugin follows you

There is no need to repeat these steps on each device. A plugin, skill, or connector added through claude.ai or the desktop app is stored with your account, which makes it available in chat on the web, on desktop, and on mobile wherever you sign in. Claude Code also picks it up, on the condition that you sign in to Claude Code with the same account you used in step 1.